Marek believes he told his studio's Linux render server to stop Claude Code after an hour without a connection, yet the log disagrees. After he connected from Claude Desktop over SSH and waited a minute, `remote-server.log` under `~/.claude/remote/run/*/` showed this text:

```
No unattended limit is set
```

The message concerns the unattended time limit for Claude Desktop SSH remote sessions, which Linux hosts support with Claude Desktop 6.6395.0 or later. It calls for two checks. First, `/etc/claude-desktop-ssh/settings.json` must exist. If SSH logins start in a container, the file belongs in that container's own `/etc`. Second, the file must have an `unattendedLimitMinutes` key, spelled exactly, as in this 60-minute example:

```json
{"unattendedLimitMinutes": 60}
```

Marek should also check when the log line was written, and ignore it if it dates from before he wrote the file.